An audit script that treats an absent group as "unlimited" misreads Claude's Rate Limits API. In a plain workspace listing, absence means only that the workspace hasn't overridden the group, so the organization's limit governs it. The script can fetch that value from the organization endpoint or ask the workspace endpoint to show inherited values too. In the second case, a group that is still absent either doesn't apply to the workspace or has no organization limit set. The query parameter that switches on this fuller view is `include_inherited=true`.